**I've been pasting a whole agreement and my question into one user message. Is there a better layout when many questions will follow?**

Separate the two so Claude's prompt cache can reuse the document. Put a short instruction in the first `system` text block and the full text in a second block marked with `cache_control`. The question goes in `messages`. With the Python SDK:

```python
client = anthropic.Anthropic()

response = client.messages.create(
    model="claude-opus-5-6",
    max_tokens=1024,
    system=[
        {"type": "text",
         "text": "You are an AI assistant tasked with analyzing legal documents."},
        {"type": "text",
         "text": "Here is the full text of a complex legal agreement: [Insert full text of a 50-page legal agreement here]",
         "cache_control": {"type": "ephemeral"}},
    ],
    messages=[{"role": "user",
               "content": "What are the key terms and conditions in this agreement?"}],
)
```

The agreement is cached as part of the prefix, and the question stays uncached.